"Anyone can post to this URL, so how do I know a message really came from Zoom?" asks an engineer wiring meeting notifications into a coworking space's booking system. The answer is signature verification, shown in the meeting-events example of the partner-built Zoom plugin in anthropics/knowledge-work-plugins. The function reads the `x-zm-signature` and `x-zm-request-timestamp` headers and builds the string `v0:${timestamp}:${JSON.stringify(req.body)}`. It computes the HMAC-SHA256 hex digest of that string keyed with the webhook secret, adds the prefix `v0=`, and compares the result with `x-zm-signature`. A match depends on knowing the secret.

```javascript
function verifyWebhookSignature(req, webhookSecret) {
  const signature = req.headers['x-zm-signature'];
  const timestamp = req.headers['x-zm-request-timestamp'];
  const payload = `v0:${timestamp}:${JSON.stringify(req.body)}`;

  const expectedSignature = `v0=${crypto
    .createHmac('sha256', webhookSecret)
    .update(payload)
    .digest('hex')}`;

  return signature === expectedSignature;
}
```